**Can the sync interval go down to one second?**

*Want near-instant memory sync on my self-hosted worker. Set the interval to 1 and it ticks every second, right?*

No, for two reasons. The memory sync interval on a self-hosted Claude Managed Agents (beta) worker has a floor of 5 seconds, with 15 seconds as the default. It also isn't a ticking clock. The value (`memory_sync_interval` in Python, `memorySyncIntervalMs` in TypeScript, `MemorySyncInterval` in Go) is the shortest time allowed between two syncs. `EnvironmentWorker` looks at it only after a call to a tool that runs in your sandbox, such as `bash`, `read`, or a custom tool, and syncs if enough time has passed since the last sync. Any such call counts, including one that has nothing to do with memory files.